**`message_start`, `fallback`, and `usage.iterations` in a merged stream**

`message_start` shows up once in a Claude stream handled by the client-side refusal fallback middleware (beta), however many models take part, because fallback events are added to the stream that is already open. A `fallback` block appears at each handover, and the final `message_delta` carries `usage.iterations`. If the refusal allows it, the fallback model continues the partial output. Should the API reject a request in that form, the middleware resends it one time without it.